Refining, annotating and sharing ideas that began in an AI chat are the follow-up steps named on one Claude marketplace listing. Text, flowcharts and images can all make the move from the chat to the page, the listing says. Those later steps take place in the Goodnotes app, and the listing in question is the one for Goodnotes.